`anthropic.BetaManagedAgentsAgentMessageEvent` is the Go SDK type that carries the agent's message in a Claude Managed Agents event stream. A loop tailing the session matches it in a type switch on `event.AsAny()`, where `event` came from `stream.Current()`. Inside the case, `event.Content` holds the message's blocks, and printing each `block.Text` writes out the agent's text.

```go
switch event := event.AsAny().(type) {
case anthropic.BetaManagedAgentsAgentMessageEvent:
    for _, block := range event.Content {
        fmt.Print(block.Text)
    }
}
```